**Q: Heartbeat for self-hosted work in the Anthropic TypeScript SDK: what's the call, and does it hand back the work object like `ack` does?**

The call is a beta method under `client.beta.environments.work`:

```ts
client.beta.environments.work.heartbeat(workID, { ...params })
```

It sends POST /v1/environments/{environment_id}/work/{work_id}/heartbeat. The first argument is the work ID rather than the environment ID, followed by a params object.

Its return type is not the one `ack` uses. A heartbeat returns a dedicated type, `BetaSelfHostedWorkHeartbeatResponse`, whereas `ack`, `retrieve`, `update` and `stop` in the same namespace each return a `BetaSelfHostedWork`. Annotate the heartbeat result with `BetaSelfHostedWorkHeartbeatResponse`.